The threat model of SEP-3415, the Model Context Protocol (MCP) Events extension created 2026-10-05, sorts threats by delivery mode. Payload threats, such as prompt injection, and authorization threats, such as delivery after access is revoked, apply to all three modes: poll, push and webhook. The remaining threats, including SSRF, forged deliveries and replay of captured deliveries, are specific to webhook mode, which is the only mode that makes outbound requests to URLs supplied by the client.